**These citations repeat whole sentences from my documents. I figure that's inflating my output token count. Is it?**

It isn't. In Claude API citations, the `cited_text` field holds the exact text being cited, and it is not counted toward output tokens. That holds for plain text documents, whose citations have the type `char_location`, and for PDF documents, whose citations have the type `page_location`.

Internally, the model outputs citations in a standardized format, and these are then parsed into cited text and location indices. The `cited_text` field is provided for convenience. If you currently prompt Claude to write out direct quotes, you might see cost savings by moving to the citations feature. Enabling it does add a slight increase in input tokens.